Ask Claude Code for a document intended for other people, and on an account that has Claude Docs available, Claude can use a connector that was never configured by you or by an Owner. Anthropic provides certain connectors (MCP servers delivered through a claude.ai subscription login) on its own, and this is one of them. It needs no setup and can be switched off individually. Running `/mcp` shows it under the name `claude.ai Claude Docs`.